**Browser tool use blocks in the Claude Messages API**

`BrowserLeftClickToolUseBlock`, `BrowserLeftClickDragToolUseBlock`, `BrowserLeftMouseDownToolUseBlock`, `BrowserLeftMouseUpToolUseBlock` and `BrowserListTabsToolUseBlock` represent calls to five browser tools in the Claude Messages API. All five have the same shape: `type: "tool_use"`, an `id` string matching `^[a-zA-Z0-9_-]+$`, a `caller`, the tool's `input`, a `name` equal to the tool's name, and `toolset_name: "browser"`. Only the `input` type and `name` vary. The fields of `BrowserListTabsToolUseBlock` show the pattern:

```
type: "tool_use"
id: string
caller: ToolUseCaller
input: BrowserListTabsInput
name: "list_tabs"
toolset_name: "browser"
```